After months of tuning a release-notes agent, a developer-tools team learns that it must read build artifacts from servers reachable only inside the office network. The lead fears rebuilding the agent from scratch.

No rebuild is needed in Claude Managed Agents (beta). The model, prompt, and tools are set on the agent, while the environment sets where tools and code run. Moving from a cloud environment to a self-hosted sandbox takes three steps:

1. Keep the existing agent.
2. Create a `self_hosted` environment.
3. Reference that environment's ID in new sessions and deployments.

The team also runs a worker, the program that executes the agent's bash and file tool calls on its machines. Because those calls run inside the network, they can reach internal services that aren't publicly routable.